The current setup of a Claude API workload is never left out when candidates are timed in a measured latency search. It runs as the baseline alongside the candidate configurations, each a model, effort and thinking combination, and all of them work through the same tasks interleaved rather than one after another. One such round is a pass, or a run. When the round spans the entire eval apart from tasks set aside, it is a full pass.